**Q:** If wrapping a command in srt throws, I should still call `cleanupAfterCommand()` to be tidy, right?

**A:** No, skip it in that case. In Anthropic Sandbox Runtime (srt), a wrap that threw an error, such as a Linux wrap-time refusal raised as `LinuxSandboxProfileError`, has already released whatever it held. Nothing is left for you to clean up. Calling `cleanupAfterCommand()` for the failed wrap does harm instead: a sandbox that is still running loses its mount points. If your cleanup code runs regardless of outcome, make sure it does not run for a wrap that threw.